Hui Min Barzani runs two Claude Code sessions side by side on her Mac. One is grinding through a long migration, and the other needs to know when that work has settled so it can start the follow-up. Checking over and over wastes effort.

Since version 2.1.236, Claude Code's cross-session `SendMessage`, the tool one session uses to message another, accepts `notify_when_idle`. It asks another Claude Code session on the same machine to send one notice the next time it goes idle.

The option is opt-in, so it applies only when requested. It is one-shot, meaning a single notice arrives for that request. No polling is involved. In 2.1.236 it was added for macOS and Linux, which covers Hui Min's setup, since both sessions live on one machine.